A reviewer who submits GitHub's native Approve review on an agent-authored PR may see the approval status stay the same for a while. The review does count toward the threshold, yet it starts no workflow run, so it registers only at the next push or `/approve` comment. Pushes have a second effect: the head SHA changes, and any `/approve <old-sha>` comment written for the previous head is flagged stale. This is how Agent Approval Check in anthropics/claude-code-action re-evaluates on each new push or comment.